**Two IDs to collect before routing a gateway to Anthropic-managed Claude on Google Cloud**

Collect two identifiers before pointing a Claude apps gateway (Claude Code v2.1.307 or later) at Claude Models on Google Cloud (Anthropic managed). One comes from Google Cloud: the ID of the project in which the service was set up. The other comes from the Claude Console: a `wrkspc_` ID. Neither is optional. In `gateway.yaml`, the first goes in `project_id` and the second in `workspace_id`, on the `upstreams` entry whose provider is `anthropicGoogleCloud`:

```yaml
  - provider: anthropicGoogleCloud
    project_id: example-prod                # Google Cloud project ID
    workspace_id: wrkspc_01ABCDEFGHIJKLMN   # from the Claude Console
    auth: {}
```